**Glossary: refusal and fallback terms on Claude Platform**

**Safety classifier.** A check that runs on Claude API requests and on responses. It can decline a request.

**Refusal.** What the Claude API returns after a classifier declines. It is a normal response, but its answer is missing or incomplete. The calling app has to notice it.

**Fallback.** Sending the declined request, unchanged, to a different model. Safeguards differ from model to model, so the second one can usually answer. The reply then comes from that second model, and it might be less capable than the first choice.

**Server-side fallback.** The form of fallback in which the API itself retries on another model inside a single request. It is in beta, and the request can name only permitted models.

**Client-side fallback.** The form of fallback for SDK users who want a single setting on the client. It is also in beta. Every retry that it makes is an additional request.

**Your own retry.** Fallback code that the developer writes, suited to apps whose retry logic is custom.

**Fallback credit.** What hand-written retry code redeems so that the app avoids paying for a second cache write.

The three forms of fallback differ mainly in who performs the retry. A team that wants one request to come back with an answer looks at the server-side form and accepts the limit on model names. A team that configures an SDK client once looks at the client-side form and accepts extra requests. A team with special routing rules takes on both the code and the credit redemption.